# The test-failures triage reference in Anthropic's On-Call Kit

Anthropic's On-Call Kit, in the GitHub repository anthropics/oncall-kit, puts Claude in a team's incident channel to investigate alerts and post a first-pass diagnosis, with a human deciding what to do. It is a reference implementation and is not maintained. Among its files is `skills/triage/references/test-failures.md`, a worked example of a triage reference for failures in continuous integration (CI) tests.

The file labels everything in it as fictional example content to be replaced, which covers its incident IDs and counts. Real reference files come from the `oncall-setup` Mine phase, which drafts them from a team's own incident history in the same structure.

That structure has five parts, in this order:

1. Symptoms
2. First checks
3. Correlation table
4. Known causes
5. Escalation

Under Symptoms, the example names four ways the problem presents itself:

- Tests fail across unrelated pull requests, not just on one branch.
- Tests that should run are silently not running. This is a coverage gap, which the file calls "the quiet one".
- A single test flakes at an elevated rate.
- CI is green locally but red in the pipeline, or the reverse.

The files in `skills/triage/references` show a growth gradient. The test-failures reference and its siblings represent the medium shape that a reference has a few weeks in. The file `deploy-rollout.md` shows what one looks like after a quarter of accreted incidents.